The research-heavy stages of Garner Health's development lifecycle for Claude Code agents could not be done under the earlier approach to permissions, by the account of platform engineering manager Evan Magnussen. He described that earlier permission management as a tedious cycle of hand-curating approved command lists and watching piped commands get rejected. What made those stages possible, he noted in Anthropic's August 2026 article on the subject, was auto mode, the setting that replaces per-command approval with a classifier's evaluation of each action.